**Five archived errors among a deployment's pause reasons**

Agent, environment, memory store, vault and workspace are the five names that come with an archived error in the pause reason of a Claude Managed Agents deployment. Anthropic's beta Terraform provider gives each one its own read-only attribute in the `anthropic_beta_deployments` data source, inside the block for the failed run's error. Every one of these attribute names ends in `_archived_error`:

```
items.paused_reason.error.error.agent_archived_error
items.paused_reason.error.error.environment_archived_error
items.paused_reason.error.error.memory_store_archived_error
items.paused_reason.error.error.vault_archived_error
items.paused_reason.error.error.workspace_archived_error
```